**How long does everything last in Claude Platform OAuth?**

*And if I keep refreshing, does the refresh token live indefinitely?*

It doesn't. The refresh token's clock starts at the code exchange, and refreshing never pushes the end date back. These are the lifetimes in the Claude Platform OAuth beta:

| Item | How long |
| --- | --- |
| `request_uri` returned by the pushed authorization request (PAR) endpoint | 10 minutes, one use |
| Authorization code | 5 minutes, one use |
| `access_token` | Up to 1 hour |
| `refresh_token` | Up to 1 year from the code exchange |

Avoid hardcoding these numbers where the server tells you the lifetime. If a response includes `expires_in` or `refresh_token_expires_in`, go by that value instead of the figures above.